Ayesha coordinates several Claude Code sessions that pass messages to one another: one in VS Code, one scripted and one in the cloud. Sometimes a message never arrives, and she can't tell why.

A cross-session message can be held or dropped, and Claude Code 2.1.328 (November 19, 2026) added three ways to find out:

- A warning appears when a message from a session that skips permission prompts may be held and dropped by a cloud session.
- VS Code shows a notice when a message from another session is held, with a link to the settings file that can allow it.
- `claude -p` text output says on stderr when a message from another session is held or dropped, and how to allow it.

Ayesha follows the link in VS Code and makes her script capture stderr as well as stdout.